**What is the `_upgraded` database, and can I drop it?**

*After rolling back self-hosted Claude Managed Agents with a database restore, I see a database ending in `_upgraded` taking up disk. Looks like junk. Safe to delete straight away?*

It isn't junk yet. The `_upgraded` database still contains what your clients wrote between the backup and the restore. The restored database lacks those records, because a restore discards everything written since the backup started.

Dropping `_upgraded` is permanent, so keep it until you are certain you don't need any of those records. The restore procedure requires disk space for two databases because your current database stays until you delete it. Once you are sure, you can drop it on either Kubernetes or Docker Compose.